**A login prompt for a server that has no login**

Trainers at a software company use Claude for PowerPoint through an LLM gateway. Their administrator added a public documentation server that is open to everyone, yet the "Connectors" menu offers a sign-in that leads nowhere. His entry contains just a `url` and a `label`.

The cause is a default in `mcp_servers`, the list of remote MCP servers that the Claude Office add-ins use on third-party platforms. The `discover` field decides whether users sign in with OAuth, and it defaults to `true` when an entry has no `headers`. A server needing no authentication has no headers, so the add-in offers a sign-in that the server can't complete.

The fix is to set the field explicitly:

```json
{ "url": "https://docs.example.com/mcp", "label": "Public docs", "discover": false }
```

An add-in that is already running can keep showing the old button until it reloads.